A Team or Enterprise organization that uploads its own desktop extension, such as a local MCP server that looks up orders in an internal database, needs members' computers to permit the install in Claude Desktop. Extensions must not be turned off there, the directory must not be turned off, and the extension must be signed wherever signatures are required. In terms of device keys, the settings installed by a device management tool, that means not setting `isDesktopExtensionEnabled` or `isDesktopExtensionDirectoryEnabled` to `false`, and signing the extension when `isDesktopExtensionSignatureRequired` is `true`.